An editor at a trade magazine clicks "approve" in the review screen that Noor built, and the waiting fact-checking agent now has to be told. In Claude Managed Agents, the session has been idle since the agent called a custom tool to escalate, and the decision goes back as a `user.custom_tool_result` event. Its `custom_tool_use_id` is the ID of the `agent.custom_tool_use` event being answered. Noor's review UI calls this Python function once the editor decides:

```python
import json
from anthropic import Anthropic

client = Anthropic()

def submit_review(session_id: str, custom_tool_use_id: str, decision: str):
    client.beta.sessions.events.send(
        session_id=session_id,
        events=[{
            "type": "user.custom_tool_result",
            "custom_tool_use_id": custom_tool_use_id,
            "content": [{"type": "text",
                         "text": json.dumps({"human_decision": decision})}],
        }],
    )
```

Noor can keep this code unchanged when she moves from a streaming prototype to a `session.status_idled` webhook. The response is identical in both designs; what differs is how the server learns there is work to do.